AWS GovCloud (US) and the China regions cannot host a bucket made by Claude's Enterprise Frontier Safeguards (EFS) Terraform setup, and neither can any other separate part of AWS. The roles trust an Anthropic AWS account that exists only in the standard regions, so the file checks this first:

```hcl
condition = data.aws_partition.current.partition == "aws"
```

Failing that precondition leaves nothing created. Choosing a bucket name that any AWS account has already taken has the same result. The apply also halts when your AWS profile or `AWS_REGION` points somewhere other than the value passed as the `region` variable.